# Self-test: which Claude API tools accept which optional properties?

A Claude API request declares tools in its `tools` array. Server tools run on Anthropic's infrastructure, client tools have an Anthropic-defined schema but run in your application, and user-defined tools are the ones you write yourself.

**Exercises**

1. Name every optional tool definition property.
2. A teammate adds `eager_input_streaming: true` to the Bash tool (`bash_20250124`). Is that supported?
3. Which of these can carry `input_examples`: the memory tool, the web fetch tool, the browser use toolset, a user-defined tool?
4. The wait tool (`wait_20261101`) is a client tool. What happens if it is declared with `input_examples`?

**Answers**

1. There are six: `cache_control`, `strict`, `defer_loading`, `allowed_callers`, `input_examples` and `eager_input_streaming`. Together they control loading, who may call the tool, and validation of its inputs. Availability differs by tool type.
2. No. Only user-defined tools take `eager_input_streaming`. On those, `true` turns on fine-grained input streaming and `false` keeps standard buffered streaming for that one tool. Bash is provided by Anthropic, so it is excluded even though your application executes it.
3. The memory tool (`memory_20250818`) and the user-defined tool can. The property supplies sample input objects that show Claude how to call a tool, and it is open to user-defined tools and Anthropic-schema client tools. Web fetch is a server tool, so it is out. `browser_toolset_20260801` and `computer_toolset_20260801` are client toolsets that don't accept it either.
4. The API returns a 400 error. Of the six properties, the wait tool accepts `cache_control` alone, and `strict`, `defer_loading`, `allowed_callers`, `input_examples` and `eager_input_streaming` are each refused with a 400.